# Self-test: cache losses on the Claude API that cannot be routed around

Many request changes on the Claude API have a form that preserves the prompt cache. These questions concern the cases that have none, plus one older-model behavior. The cache has three tiers, for tools, system and messages.

**Can a conversation change models and keep its cache?**
No. Caches are scoped to a model, and a model switch has no cache-preserving form. An agent that wants cheaper sub-tasks should keep its main loop on one model and spawn a subagent for them.

**What happens to the cache when the API drops a thinking block?**
The messages cache changes from the dropped block's position onward, and the tools and system caches stay intact. No workaround exists. A block can be dropped because it was replayed to a model that cannot read it, or through a history-editing-check `drop_block`.

**Does passing thinking blocks back always cost cache?**
No. A block that the receiving model can read, returned unchanged, keeps the cache intact.

**Which earlier models read thinking blocks from Claude Fable 5.2 or Claude Mythos 5.2?**
None. A model released before them cannot read those blocks, so the API drops them on any request that replays them to such a model.

**An agent on Claude Haiku 4.5 has thinking enabled, and a plain user message follows a round of tool use. What does `usage` show?**
A spike in `cache_creation_input_tokens`, the count of tokens written to cache. On Haiku models through Haiku 4.5, Opus models before Opus 4.5 and Sonnet models before Sonnet 4.6, a regular (non-tool-result) user message strips previously cached thinking blocks. Every message after the first stripped block falls out of cache.